Priyanka runs operations for an events agency. Before she recommends an add-on to her team, she wants the exact list of actions that produce a document or change its form.

The PDF.net plugin for Claude lists 20 tools, which are the named actions it makes available in Claude. Six of them create or transform PDFs: `generate_pdf_document`, `merge_pdf_documents`, `split_pdf_document`, `compress_pdf_document`, `convert_pdf_document` and `copy_pdf_document`. Most line up with features in the plugin's marketplace listing, which describes generating PDFs from a prompt, merging up to 20 PDFs, splitting by page range, compressing, and converting to Word, Excel or PowerPoint. Priyanka can compare these six names with her team's routine jobs, such as producing proposals and combining venue documents.